**We get flooded with dealer runs, broker emails and chat all day. Can Claude turn that into something usable, and which models do it?**

Anthropic's guide "The AI Investment Firm" assigns this job to smaller Claude models, without naming particular ones. They parse four kinds of input: dealer runs, axes, chat and broker emails. The output is structured quotes and market color. That structured material then goes to two places, research and the trading desk's quote history. The guide sums up the idea by saying that parsers turn dealer chatter into structured data, and it lists the task among its four main use cases for front-office trading and execution.